To bound how many options a user selects in a multi-select MCP (Model Context Protocol) elicitation, the schema carries a lower and an upper limit. This example asks for between one and three colors:

```json
{
  "type": "array",
  "minItems": 1,
  "maxItems": 3,
  "items": { "type": "string", "enum": ["Red", "Green", "Blue"] }
}
```

The lower limit is `minItems` and the upper limit is `maxItems`. Each takes a number, each is optional, and both apply to titled and untitled multi-select enums in proposal SEP-1330 (created 2025-08-11). Changes to the protocol after that SEP was finalized appear only in the current specification and its changelog.